**Q: RTMS events are just Zoom's regular webhook events under another name, aren't they?**

They are not. The Zoom plugin's guide "Retrieve Meeting Details and Subscribe to Events" (anthropics/knowledge-work-plugins) marks RTMS events as different from webhooks. A webhook is a server-side HTTP event, while RTMS events arrive over the RTMS WebSocket, Zoom's real-time media connection. The guide lists these six:

- `participant_joined`: sent in real time when a user joins.
- `participant_left`: sent in real time when a user leaves.
- `active_speaker_change`: information about the current speaker.
- `audio`: the raw audio stream in PCM.
- `video`: raw video frames.
- `transcript`: live transcription.

A webhook still plays a part in this pattern, since your code waits for `meeting.rtms_started` before it connects to the WebSocket.